Every three months, a risk manager at an energy company updates her list of known risks. Between updates, teams launch new agents and swap in newer models, so the list is stale before the review meeting ends. She wonders where automation should begin.

Jason Clinton, Anthropic's Deputy CISO, puts this first among the lessons from the agents that Anthropic's Governance, Risk, and Compliance teams run: "Take the risk register first." In his CISO guide to agentic AI he explains that a register reviewed quarterly can't govern systems that change faster than the risk governance process can document new risks. His recommendation is to find a way to automate the register, possibly by integrating an agent with the security review process.